**I run a sales team and I'm tired of AI tools that give me rough notes with no way to check them. What does Claude actually hand back?**

According to Anthropic's Claude for sales page, Claude returns content that is ready for review. Three kinds of output are named: account briefs, proposal decks built in your team's template, and Friday forecasts. Anthropic says these come with citations linked to their sources, so a reviewer can follow a citation to see where a statement came from. The page's heading for this is "Polished content, ready for review."